**After the backend is done, what's left for the agent in riv2025-long-horizon-coding-agent-demo?**

Two phases remain in the agent build order given by prompts/BUILD_PLAN_TEMPLATE.md in Anthropic's archived repository:

```
Phase 3: Wire VITE_API_URL into frontend, connect to live API
Phase 4: Polish UI, write tests, final commit
```

During Phase 3 the agent wires `VITE_API_URL` into the frontend so that the application connects to the live API. Phase 4 is the finishing stage, in which the agent polishes the UI, writes tests and makes the final commit. Both follow Phase 2b, where the full Lambda handlers are implemented.